**Which event type records each user or system input in an Amazon Bedrock session**

Input to a Managed Agents session on Amazon Bedrock (beta) is typed by purpose. A conversation message is `user.message`, pausing the agent is `user.interrupt`, and approving or denying a pending tool is `user.tool_confirmation`. Tool results appear as `user.custom_tool_result` for custom tools or `user.tool_result`. A mid-conversation system message is `system.message`. Two more types have limits: `user.define_outcome` cannot be sent, since outcomes are unsupported on Amazon Bedrock, and `user.mcp_elicitation_response` causes a 400 error in a List Events filter when the service lacks MCP elicitation support.